For a developer whose work is spread over GitHub, Slack, and Linear, the Claude desktop app's Code tab offers a way to bring that workflow together with Claude Code sessions. Those three services are examples of what can be linked rather than a complete list. The Claude Code Desktop capability for this is connecting external tools.